**Letting Claude Code sign developers in to the cloud provider**

An organization that manages Claude Code through the Enterprise Admin Console can have Claude Code itself sign developers in to its cloud provider. The supported options are Google, Workforce Identity, and Entra ID. Where either of the last two uses the `broker` flow, terminal users on version 2.1.345 or newer get a browser sign-in only once an admin permits it. This capability is called in-app sign-in.